`input_schema` on a Claude Managed Agents (beta) custom tool is subject to two keyword restrictions with different reach. Reference keywords, `$ref` among them, are rejected wherever they occur in the JSON Schema, however deeply nested. The restriction on `oneOf`, `anyOf`, and `allOf` applies to the schema's top level. The schema below has none of those three at its root, yet it is rejected because of the nested reference:

```json
{
  "type": "object",
  "properties": {
    "address": { "$ref": "#/$defs/Address" }
  }
}
```